Before an interview leaves Anthropic, whether it is shared with an outside party or published, the connection between that interview and the participant's Claude account information is removed. Anthropic describes this step as de-linking, and commits to it for Anthropic Interviewer, the research survey tool on its consumer Claude products, for every session finished on September 29, 2026 or later that is shared or published externally.